**Finding input types for MCP, task, cron and worktree tools**

Code written with the TypeScript Agent SDK can type calls to these built-in Claude Code tools with exported definitions. Cron calls have `CronCreateInput`, `CronListInput` and `CronDeleteInput`. Task calls have `TaskCreateInput`, `TaskUpdateInput`, `TaskGetInput`, `TaskListInput` and `TaskStopInput`. MCP calls have `McpInput`, `RefreshMcpToolsInput`, `ListMcpResourcesInput`, `ReadMcpResourceInput` and `ReadMcpResourceDirInput`. Entering and leaving plan mode or a worktree maps to `EnterPlanModeInput`, `ExitPlanModeInput`, `EnterWorktreeInput` and `ExitWorktreeInput`. There are also `WorkflowInput`, `ScheduleWakeupInput`, `RemoteTriggerInput`, `PushNotificationInput`, `ReportFindingsInput`, `ProjectsInput`, `ArtifactInput` and `ShowOnboardingRolePickerInput`. Each one is a member of the `ToolInputSchemas` union in `@anthropic-ai/claude-agent-sdk/sdk-tools`.